# Troubleshooting: webhook endpoint activities in the Claude Compliance API

These entries cover webhook endpoint records returned by `GET /v1/compliance/activities`, the activity feed of the Claude Compliance API.

**The `url` field is blank on a creation record.**
This is expected. On `platform_webhook_endpoint_created`, `url` is always empty because the endpoint's destination URL is not recorded. Identify the endpoint by `webhook_endpoint_id`, a tagged ID such as "wep_01HX...".

**A creation record has no `workspace_id`.**
Normally this field holds the tagged ID of the workspace that the endpoint belongs to, for example "wrkspc_01HX...". It is omitted when no workspace was recorded. An organization webhook endpoint is one such case, since it belongs to the organization rather than to a workspace.

**An endpoint's old signing secret no longer works.**
Look for `platform_webhook_endpoint_secret_updated` with the matching `webhook_endpoint_id`. That activity means the signing secret was rotated, and the previous secret was invalidated immediately.

```
GET /v1/compliance/activities?activity_types[]=platform_webhook_endpoint_secret_updated
```

**You need to know whether an endpoint was changed or removed.**
A configuration change is recorded as `platform_webhook_endpoint_updated`, and a removal is recorded as `platform_webhook_endpoint_deleted`. Both carry `webhook_endpoint_id`, and both may carry `workspace_id`.

**The activity you expect is not on the first page.**
The list is paginated, and a page can hold fewer than `limit` activities while `has_more` is `true`. Keep paging until `has_more` is `false`.